**Q: I assumed per-region or per-customer URLs were off limits for a brand-new Claude connector submission. Do I have to start with a single URL?**

No. In the Claude connector submission portal, a new submission can select any option under **Users connect to different URLs**. That includes **Multiple URLs**, a fixed list of labeled URLs that users pick from, and a **URL pattern**, a regular expression that each user's own URL must match.

The restriction applies at publishing time, not at submission time. A listing that uses one of these options can go live only once it has the **Verified** label, and its review takes longer. Allow for that extra review time when you plan the launch of your remote MCP server.